`client.messages.create(...)` on an `Anthropic` client is the basic synchronous call in the Anthropic Python SDK. This example passes `max_tokens`, `messages` and `model`, and gets back a message. The message's `content` holds content blocks, and the reply text is in the blocks whose `type` is `"text"`.

```python
from anthropic import Anthropic

client = Anthropic()

message = client.messages.create(
    max_tokens=1024,
    messages=[{"role": "user", "content": "Hello, Claude"}],
    model="claude-opus-5-6",
)

for block in message.content:
    if block.type == "text":
        print(block.text)
```